Before writing an onboarding guide, a workplace technology trainer wants to know where staff set up their devices to confirm their identity in Claude: on phones, in the desktop app, in Slack or in a browser. A survey brought few replies.

The data is in the `trusted_device_enrolled` activity, which `GET /v1/compliance/activities` in Anthropic's Compliance API returns when a device becomes a trusted device, one that can confirm the user's identity for sensitive actions.

Its `platform` field gives the kind of client the enrollment request came from: `"android"`, `"claude_in_slack"`, `"desktop_app"`, `"ios"`, `"unspecified"`, `"web_claude_ai"` or `"web_console"`. Counting activities by that value gives her the breakdown. A second field, `enrollment_method`, tells how the user confirmed their identity when enrolling: `"oauth"`, `"session"` or `"unspecified"`. Her chart needs a bucket for `"unspecified"` in both fields.